**Turning a plugin off without deleting its settings**

Pausing a Claude Code plugin does not have to mean removing its `.claude/plugin-name.local.md` file. If the frontmatter carries an on/off field and the hook checks it, the file can remain while the plugin is temporarily deactivated. The multi-agent-swarm hook does this check:

```bash
if [[ "$ENABLED" != "true" ]]; then
  exit 0
fi
```

The plugin-dev plugin-settings reference recommends this kind of explicit control and names the field for it: `enabled: true`.